"Claude Corps Cohort 2: How to Become a Host Organization" is a webinar, now available on demand, presented by Anthropic, CodePath and Social Finance. Its audience is organizations that applied to host Claude Corps fellows. The presenters walk through four areas: the Cohort 2 timeline, the revised intake interview process, how selection and matching work, and what the agreements and grants involve. The featured speakers are Christian McIntire (Customer Success at Anthropic), Chris Coleman (Chief Product Officer, CodePath) and Jake Edwards (Managing Director, Impact Investments, Social Finance).